Some time ago, a systems engineer set a variable to `0` so that Code sessions would stop sending folder paths and user names to the model provider. His company uses Claude Desktop on third-party inference (3P) with Amazon Bedrock, and he assumes the tweak will hold indefinitely.

The variable is `CLAUDE_CODE_AUTO_MODE_SERVER`, and it stops doing that job on a fixed date. In Auto mode, a safety check reviews Claude's actions, and requests for the provider's review describe the session to the provider. Claude Code's built-in safety check ends on February 16, 2027. After that, sessions ask the provider for the review even when `CLAUDE_CODE_AUTO_MODE_SERVER` is `0`. An organization that depends on the variable to keep Code session details from the provider should turn off **Allow Auto mode** (`autoModeEnabled`) before the check ends.